**Users complain that our Claude agent runs take too long. Is there a trick with no downside?**

One lever targets exactly this, but it has a price. Tell the model that time matters and show it the elapsed time. In Anthropic's internal tests, runs took 7% to 47% less time and lost a few points of score.

That loss is why the elapsed-time clock is classed as a tradeoff, alongside model choice and effort, and not as a free win like prompt caching. The range is wide and the results are directional, so measure both run time and score on your own tasks.